`distill_documents_into_knowledge_wiki.ipynb` is the notebook of the knowledge-wiki quickstart in anthropics/claude-quickstarts, and it is run top to bottom. Every cell ships with the real output from the recorded run, so it can be read as a worked case study without running anything. Besides building and querying the wiki, the notebook checks what ran against the platform's records, measures what a question costs with the wiki and without it, and points to the dreaming cookbook for keeping the wiki current from agents' transcripts.